Before a demo, product manager Samuel wants to show his team the same math question answered twice by Claude: once in its default manner and once as a tutor. He has inherited this Python helper for the Claude API:

```python
def chat(messages, system=None):
    params = {
        "model": model,
        "max_tokens": 1000,
        "messages": messages,
    }
    if system:
        params["system"] = system
    message = client.messages.create(**params)
    return message.content[0].text
```

The optional `system` argument takes a system prompt, a plain string that guides how Claude responds. Samuel can call the helper either way:

```python
# Without system prompt
answer = chat(messages)

# With system prompt
system = """
You are a patient math tutor.
Do not directly answer a student's questions.
Guide them to a solution step by step.
"""
answer = chat(messages, system=system)
```

The first call works because the helper omits `system` from the request when none is given. This matters because the Claude API doesn't accept `system=None`.